An operations manager asks the spreadsheet analyst in the assistant-ui × Claude Managed Agents quickstart a heavy question, grows impatient, and considers either closing the tab to cancel it or sending the question again.

Neither does what she expects. Closing the tab or navigating away only drops the SSE response, the live stream of events to her browser. The agent keeps working server-side, and its reply is waiting in the chat history when she returns. Resending the message does not speed up a slow turn either; it queues a duplicate.

To halt the work, she should use the stop button in the composer, the box where messages are typed. That button sends a real `user.interrupt` event to the Managed Agents session. If she still wants the answer, she can leave and read it in history later.